Reading, listing, canceling and deleting batches can still succeed on a Claude Platform on AWS workspace after a lockdown policy is attached, and so can reading, listing and deleting files, provided that an Allow policy grants those operations. The reason is that an IAM Deny statement affects only the actions written in it. If the statement names just the two creation actions, new batches and uploads are stopped and nothing else is. Those two creation actions are `aws-external-anthropic:CreateFile` and `aws-external-anthropic:CreateBatchInference`.